**What the Meeting SDK Electron preflight runbook is, and where it begins**

Anthropic's knowledge-work-plugins repository on GitHub includes a partner-built Zoom plugin, a Claude plugin for planning, building and debugging Zoom integrations. Inside it, at `skills/meeting-sdk/electron/RUNBOOK.md`, is the Meeting SDK Electron 5-Minute Preflight Runbook. Its opening instruction is short: "Use this before deep debugging." The runbook describes itself as an operational convention that is recommended, and it is not a required skill file. The entrypoint of the skill is `SKILL.md`.

The first check concerns the integration surface, meaning the way the application connects to Zoom. The developer confirms that the project is a Meeting SDK embed path for Electron and not an integration that relies only on a REST `join_url`. Electron belongs to a group the runbook calls wrapper platforms, together with Web and React Native, and these require extra runtime and bridge checks.

A rule about the user interface is part of the same check. The default, or full, UI comes first. A custom UI is a later step, taken after joining and starting meetings work stably.

The second check is an inventory of credentials, in three groups:

- Meeting SDK app credentials, which are the Client ID and Secret.
- A Meeting SDK signature or JWT, generated by the backend.
- Meeting identifiers, namely `meetingNumber` and the password, plus a ZAK, the credential used for host start flows when one is needed.

Later checks in the runbook cover lifecycle order, event and state handling, and cleanup and upgrades, followed by quick probes and a decision tree for common failures.